The events quick reference table in the Zoom plugin, a partner-built Claude plugin, gives four events each for the Audio and Share categories of the Zoom Video SDK for Web. Under Audio it lists `current-audio-change`, `host-ask-unmute-audio`, `active-speaker` and `auto-play-audio-failed`. Under Share it lists `active-share-change`, `passively-stop-share`, `share-privilege-change` and `share-content-change`. A listener is attached by event name:

```javascript
client.on('current-audio-change', (payload) => { /* handle */ });
```